**I catch `PaymentRequiredError` in the Anthropic Python SDK, so billing failures on streamed `/v1/messages` calls are covered, aren't they?**

One case gets past it. In linked billing on the Claude API (beta), `linked_organization_billing_unavailable` can cut a reply that has already started, usually because the customer organization's credit ran out. On a stream, the HTTP status is `200` by then, and the SDK's class for a `402` doesn't catch the failure.

The error comes inside the stream as an `error` event. Its `error.type` is `billing_error`, and its `error.details.error_code` is `linked_organization_billing_unavailable`. Handle that event in your streaming code in addition to the `402` class.